Suppose an option comes out on top of a weighted comparison, but only when the criterion weights have precisely the values that were entered. Such a result reflects where the weights happened to be set and does not count as a real finding. Separating rankings of that kind from genuine ones is the job that the Claude for Manufacturing plugin's trade-study-report skill assigns to the sensitivity analysis, the step of recomputing a trade study under shifted weights.